**Troubleshooting: requests fail on a Claude Enterprise MCP tunnel that used to work**

*Symptom:* An MCP tunnel, which passes Claude's requests through your deployed tunnel stack to your MCP servers, ran normally for months. Now requests fail.

Expiry is a cause worth checking, because requests fail when any of three credentials lapses: the connect token, the server certificate, or the certificate authority (CA). The certificate lifetimes below apply when the stack's setup component created the certificates.

*Check the server certificate.* This certificate identifies your proxy to Anthropic and lasts 90 days. In a Docker Compose deployment, confirm that someone actually scheduled renewal, since that job is yours. A Helm deployment differs, as the chart schedules renewal.

*Check the connect token.* The tunnel client uses it to connect to the tunnel and receive requests. Its lifetime is whichever of 90, 180, or 365 days was selected at creation. To fix an expired one, ask an Owner to create a new connect token, then replace the old value in your deployment. A tunnel holds no more than 20 connect tokens, and an expired token keeps counting until it is revoked, so old tokens may need revoking first. Setup tokens have their own maximum of 20 under the same rule.

*Check the CA.* The CA signs the server certificate, and its expiry also stops requests.

*Rule out the setup token.* It lasts only 1 or 7 days, but a running install doesn't need it. An expired or revoked setup token doesn't explain this symptom.

If you supply your own certificates, no setup token is involved and certificate upkeep differs from what is described here.